**Models missing from Azure-hosted Foundry for browsing**

A web studio has an agent that walks through a museum's website, opens each exhibit page and notes broken menus. The prototype uses Claude Opus 5.6 on the Claude API, with Claude Fable 5.2 as an alternative. Production is planned for Microsoft Foundry (hosted on Azure).

Neither choice carries over. The agent depends on the browser use tool (`browser_toolset_20260801`), which lets Claude drive a browser that the application runs. For that tool, Foundry hosted on Azure lists no Claude Fable model, no Claude Mythos model and not Claude Opus 5.6.

The studio can select a model listed there for the Messages API, for example Claude Opus 5.5 or Claude Sonnet 5.6. Hosting matters: Microsoft Foundry (hosted on Anthropic) has a longer list that does include Claude Opus 5.6 and the Fable and Mythos models.